Giving a Claude Managed Agents session a higher-intelligence model to consult is a change to the agent's configuration, not a new tool definition. The developer decides which model should advise and writes it under `model` in the following entry, in place of the dots:

```
"advisor": {"type": "enabled", "model": ...}
```

That entry belongs in the agent's `multiagent` block. Options called `max_uses`, `max_tokens` and `caching` should be left out, since Managed Agents doesn't take them here. The entry is the `advisor` setting, which is in beta.